**Q: I was expecting the risk table in a `/vendor-review` report from Anthropic's Operations plugin to give each risk a numeric score. Is that how it works?**

It uses levels, not numbers. In the output template of the `/vendor-review` skill, which is part of the Operations plugin in Anthropic's anthropics/knowledge-work-plugins repository, each risk gets two ratings, one for likelihood and one for impact, and each rating is High, Med or Low. A final column lists a mitigation for that risk:

```markdown
| Risk | Likelihood | Impact | Mitigation |
|---|---|---|---|
| [Risk] | High/Med/Low | High/Med/Low | [Mitigation] |
```

Because likelihood and impact have separate columns, a risk can be rated Low in one and High in the other.